An HVAC contractor needs 220 filters, but the supplier sells them only in cases of 40. Should she take five cases or six?

The inventory-planner skill in Anthropic's small-business plugin tells Claude to round a reorder quantity up to pack size. The exception is when rounding up would overshoot 90 days of cover at the sizing velocity, which is the 28-day sales rate. In that case Claude rounds down and says so.

The check adds stock on hand to the ordered units and divides by the sizing velocity. With 38 filters on hand and six cases (240 units) ordered, the total is 278, about 68 days at 4.1 a day. That is under the 90-day ceiling, so six cases is fine. Had the figure landed over 90 days, the order would drop to five cases and the line would explain why.